HIPAA-readiness on Claude Enterprise lets eligible organizations enable a HIPAA-ready configuration and accept a BAA from organization settings. It is available on the self-serve plan, which is purchased online, and on the sales-assisted plan, which is purchased through Anthropic's Sales team. The purchase route doesn't decide whether the HIPAA-ready configuration and the BAA are offered, though the organization must be eligible to enable them.